While reading session threads, the developer of a home-renovation planner finds a helper that nobody on the team built. The lead agent was given a plumbing specialist and an electrical specialist, yet it handed a tiling question to an agent of its own making.

In Claude Managed Agents (beta), this comes from `subagents.inline_agents` in the `multiagent_20261001` block. Its default, `{"type": "enabled"}`, lets the agent delegate to agents it defines itself as well as to the roster, the list in `subagents.predefined_agents`. To hold delegation to the listed specialists:

```python
"subagents": {
    "type": "enabled",
    "inline_agents": {"type": "disabled"},
    "predefined_agents": [...],  # at least one agent
}
```

With it disabled, the roster needs at least one agent or the request is a 400. Workflow runs have their own separate setting, `workflows.inline_agents`. The type is not accepted on Amazon Bedrock.